# The Claude Pro Plan: An Overview

The Claude Pro plan is Anthropic's paid subscription to the Claude chat experience for individual consumers. It is offered only in certain supported locations. An organization that wants to use Claude with a team should look at the Team and Enterprise plans.

## What a subscriber receives

Pro comes with these benefits:

- **More usage per session** than the Free plan allows.
- **Priority access** to Claude during high-traffic periods.
- **Early access to new features** that help a person get the most out of Claude.
- **A Claude profile**, which is in beta. A Pro subscriber can create a profile, pick a username, and add artifacts they have made to it. Public profiles aren't available in all regions.

## What it costs

In the US, Pro is $20 per month. Where local currency is supported, the plan is priced in that currency, and the monthly amount varies by region. Tax handling also differs: in some regions the displayed price already contains the applicable taxes, and in others tax is added at checkout.

## How usage is bounded

More usage does not mean unlimited usage. Pro has two limits: a five-hour limit, also called the session limit, and a weekly usage limit. The weekly limit applies across all models, so switching to a different model does not take a subscriber outside it.